**Couldn't I start synthesizing each sentence while Claude is still writing the next one? What's the catch?**

You can, and the Claude Cookbook's Python notebook "Low latency voice assistant with ElevenLabs" tries exactly that with `claude-haiku-5-5`. It collects text from `stream.text_stream` (where `stream` comes from `messages.stream`) in a buffer and watches for `.`, `!` or `?`:

```python
import re

sentence_pattern = re.compile(r"[.!?]+")
sentence_buffer = ""
for text in stream.text_stream:
    sentence_buffer += text
    if sentence_pattern.search(sentence_buffer):
        sentences = sentence_pattern.split(sentence_buffer)
        # send each of sentences[:-1] to ElevenLabs text-to-speech
        sentence_buffer = sentences[-1]
```

Every complete sentence goes to ElevenLabs text-to-speech right away. The catch is audio quality. Each sentence is synthesized on its own, with no context about what follows, so rhythm, stress and intonation don't carry over and the result sounds disconnected and unnatural.